The `type` field of a PagerDuty log entry takes the values below, as listed by the pagerduty-api skill in Anthropic's claude-tag-plugins repository. One of them carries an extra detail: a `notify_log_entry` has a `.channel.type`, which is `sms`, `phone`, `email` or `push_notification`.

```
trigger_log_entry
acknowledge_log_entry
unacknowledge_log_entry
assign_log_entry
escalate_log_entry
notify_log_entry
resolve_log_entry
snooze_log_entry
annotate_log_entry
responder_request_log_entry
status_update_log_entry
```